A founder's side repository, kept under her personal GitHub account, never shows up when an indie comics storefront lists what Claude can reach, yet Claude has edited it. Emptying both lists by script changed nothing.

Get Bundle Repositories in the Claude Tag API (beta, restricted to Claude Enterprise organizations) doesn't show everything a Bundle holds. Among the access it leaves out is access to a personal account's repositories, and access through a GitHub Enterprise host that uses a port other than 443 or is set up twice. Either kind can be write access.

Sending empty `repositories` and `read_only_repositories` lists to Update Bundle Repositories doesn't remove it, because this access stays in the Bundle even when both lists are cleared. The storefront's admin has to change it in claude.ai.